On Friday afternoon, a QA tester named Dele has two phones on his desk and a new build of a Flutter app for language-exchange calls. He wants to confirm that a call really works between them, but the build has only a join button.

The Zoom plugin in the anthropics/knowledge-work-plugins repository sets out a minimum realtime media UX checklist for practical two-device validation of a Zoom Video SDK Flutter app. It calls for these controls and views:

- join / leave session
- local mic mute-unmute
- local video on-off
- camera switch
- speaker toggle
- remote participant video tiles
- event log panel (timestamped)

Dele sends the list to the developer as the requirement for the next test build. With it, he can mute one phone, switch its camera, watch the remote tile on the other phone, and read the timestamped events in the log panel.